Noor, a platform engineer, stood up a new metrics collector and updated its address in each repository's `.claude/settings.json`. No Claude Code data arrives there.

On Claude Code v2.1.282 or later, project and local settings can't use `env` to choose where OpenTelemetry data goes. The restriction covers the exporter selectors `OTEL_LOGS_EXPORTER`, `OTEL_METRICS_EXPORTER`, and `OTEL_TRACES_EXPORTER`, except for the value `none`, along with `OTEL_EXPORTER_PROMETHEUS_HOST` and `OTEL_EXPORTER_PROMETHEUS_PORT`. It also covers `OTEL_EXPORTER_OTLP_*` variables ending in `_ENDPOINT`, `_HEADERS`, `_PROTOCOL`, `_CERTIFICATE`, `_CLIENT_KEY`, or `_INSECURE`, in generic and per-signal forms, such as `OTEL_EXPORTER_OTLP_ENDPOINT` and `OTEL_EXPORTER_OTLP_METRICS_HEADERS`.

The shell, user settings, and managed settings can still set them. Noor deploys the address through managed settings:

```json
{
  "env": {
    "OTEL_EXPORTER_OTLP_ENDPOINT": "https://collector.example.com"
  }
}
```